The Claude Cookbook's Python implementation of the orchestrator-workers pattern (December 19, 2024) processes its workers sequentially. After the orchestrator LLM has defined the subtasks, the worker LLMs that complete them run one at a time. This describes the example implementation, which leaves room for a faster design. For better performance, the recipe suggests parallelizing the worker calls, and it names two ways to do so: asyncio or thread pools.